# Retrospective: a document-tagging job that filled its child threads

**Background.** Our team used Claude Managed Agents multiagent orchestration (beta) on the Claude API to tag 60 independent reports in one session. The agent definition held only this multiagent setting:

```json
{
  "multiagent": { "type": "multiagent_20261001" }
}
```

**What happened.** The agent delegated reports to subagents, each working in its own session thread. We archived none of them, and the session reached its ceiling of 25 child threads at a time.

**Contributing factors.**

1. We assumed the configuration would select a workflow. In fact, this type enables both `subagents` and `workflows` by default, each with `inline_agents` on, meaning agents that the agent or a workflow defines itself. Enabling an approach makes it available, and the agent decides when to use it.
2. Our system prompt never said when to use a workflow run, which is how a developer guides that decision.
3. We believed finished subagents released their slots. A subagent's thread remains available for follow-up messages until we archive it, and it counts toward the 25 even when idle.

**What fit the job.** Dynamic workflows, in which the agent writes a program that runs many agents in the background, suit most work that needs several agents. A run's threads are outside the 25-thread count, as are advisor threads. Subagents are the better match when the agent must follow up after a report, or needs listed specialists with their own system prompts and tools. Tagging required neither.

**Actions.**

- State in the system prompt that batches of independent reports call for a workflow run.
- List the session's threads and archive subagent threads that need no follow-up.
- Review whether to limit the agent to agents that we list.